A support lead at a small software consultancy notices that clients bring her the same few telephony integration problems week after week. She would like a short list of what other developers have been asking, so that her team can work through the likely causes in order.

The Zoom plugin, a partner-built Claude plugin in the anthropics/knowledge-work-plugins repository on GitHub, has such a list in its phone skill. The file `partner-built/zoom-plugin/skills/phone/references/forum-top-questions.md` is titled "Forum-Derived Top Questions (Phone)". It describes itself as a checklist of the most common recent Developer Forum asks for Zoom Phone integrations. After a set of routing questions to ask first, it covers Smart Embed failures, the `call_logs` to `call_history` migration, recording download authorization errors, the `2013`/`2031` error, webhooks, call correlation and pagination. Most topics pair the common questions with an answer pattern.